An associate preparing a workbook for a client meeting is tempted to highlight growth in green, risks in orange and totals in yellow. A senior colleague tells her the result looks cluttered, and she asks what a restrained default would be.

The 3-statement-model skill in Anthropic's anthropics/financial-services repository sets a minimal blue and grey palette for cell fills: 3 blues, 1 grey and white. It tells Claude not to introduce greens, yellows, oranges or multiple accent colors as fills, on the grounds that "a clean model uses restraint."

This palette is only the default. It gives way when the user specifies something else, and if the template already has its own color scheme, Claude follows the template. So if the associate's firm supplies a template with house colors, those colors win over the blue and grey scheme.